**What to spell out when asking for an asset check**

Getting violations sorted by type, followed by a total of passing assets, starts with four instructions. State which files hold the rules, for example a brand-guidelines PDF and a text file of required legal copy. List the problems to flag, such as an old logo, missing or undersized legal copy, and specific wrong hex codes beside the approved ones (#0052B3 instead of #004B9F). Ask for grouping by violation type. Ask how many assets passed all checks. Together these make up a brand audit prompt for Claude Opus 5.5 in Claude Cowork.